**Q: Our Claude API harness rebuilds `system` and `tools` whenever the user switches modes, and each rebuild costs a full cache miss. Is that just the price of flexibility?**

Usually not. Most edits to those fields have an append-only form that leaves the cached prefix intact:

- New instructions go in a mid-conversation system message, a `role: "system"` message inside `messages`, and `system` stays as it was.
- Tool changes go in `tool_addition` / `tool_removal` blocks, and `tools` stays as it was.
- Text that should not persist goes in a turn-scoped reminder, which uses `clear_at`.

Availability of each form varies by model, so verify that the model you call supports the one you need before restructuring the harness around it.